**Q: Could someone show me what a normal `srt-proxy` launch looks like? I'd also like to keep cookies from reaching the client.**

A typical host starts `srt-proxy`, the standalone proxy from Anthropic's Sandbox Runtime, like this:

```sh
# fd 3: lifeline, fd 4: listening socket, fd 5: decider socket, fd 6: CA pipe
srt-proxy --lifeline-fd 3 --listen-fd 4 --decider-fd 5 --ca-fd 6 \
  --strip-response-header set-cookie set-cookie2
```

Each number is a file descriptor the host opened beforehand. Descriptor 3 is the lifeline, a pipe whose end shuts the proxy down. Descriptor 4 is the listening socket, 5 is the socket to the decider process that rules on requests, and 6 is the pipe carrying the TLS-termination CA.

The last flag covers your cookie question. `--strip-response-header <names...>` lists response headers that are never passed back to the client, here `set-cookie` and `set-cookie2`.